**Q: My credentials match `aws_account_id`, so the Anthropic Terraform provider should be able to do whatever it needs on Claude Platform on AWS, right?**

Matching the account satisfies one of two conditions. With `platform = "aws"`, the AWS credentials that the provider signs requests with must belong to the account in `aws_account_id`, and the provider stops if they don't. They must also hold the permissions in the IAM policies for Claude Platform on AWS.

An identity in the right account that lacks those permissions hasn't met the requirements, and neither has a fully permitted identity from a different account. Check both points for whichever credentials the provider ends up using, whether they come from the default AWS credential provider chain or from the profile in `aws_profile`.